Tomás, a platform engineer at a game studio, set a cloud region and a list of permitted models on each workstation. After developers sign in to the company organization, requests go to a different region and `/model` shows a different list.

This is how Claude Code combines a computer's managed settings with the Enterprise Admin Console. For a signed-in developer, the console's connection, configured on the **Connection** page under **Organization settings > Desktop 3P**, replaces these `env` values from the managed settings: the cloud provider, region, project, resource, provider base URL, and custom request headers. When the console has a **Model list**, that list replaces `availableModels`.

Tomás should therefore make these choices in the console. The same goes for a private address such as `ANTHROPIC_BEDROCK_BASE_URL`: he enters it in **Bedrock base URL**, because an empty field sends requests to the provider's default address.